**Reaching SharePoint, OneDrive, Outlook, and Teams from Claude Desktop**

In Claude for Government, members can work with their agency's SharePoint, OneDrive, Outlook, and Teams content from inside Claude Desktop, each using a personal sign-in with their own Microsoft account. None of this is available until an administrator supplies two values, **Tenant ID** and **Client ID**, under Integrations on the admin portal's **Config** page. The feature those values turn on is the **Microsoft 365** connector, which should not be confused with the Claude for Microsoft 365 add-in.